**Choosing a diagnostic skill in WiX Stores Sales & CRO - Automations.app**

The Claude marketplace (claude.com/marketplace/plugins) lists WiX Stores Sales & CRO - Automations.app as a plugin that takes a Wix Stores URL and audits it for whatever is costing the store sales. Three of its skills deal with finding a problem and testing a change. Which one fits depends on what the store owner already has in hand.

**If there is one specific page to examine,** the skill is `wix-stores-audit`. As the listing describes it, this skill audits an exact Wix Stores page and ranks sales and signup experiments that are backed by evidence. It is meant for product, category, gallery or storefront diagnostics and for scoped review, with one condition attached: Wix Stores has been confirmed.

**If the store is not converting and funnel numbers are available,** the skill is `wix-stores-conversion-funnel-diagnostics`. A funnel is the series of steps a shopper passes through on the way to an order. Working from the store's URL and aggregate funnel data, the skill finds the step that is losing sales, distinguishes tracking issues, and recommends a measured fix.

**If something has been observed and needs a test,** the skill is `wix-stores-cro-experiments` (CRO is conversion rate optimization). It creates a measurable conversion experiment around an observed Wix Stores product page, gallery, offer or signup. The listing names change plans, analytics guardrails and mobile merchandising as its uses.

In short, the audit skill returns a ranked set of experiments for a page, the funnel skill returns the losing step and a fix, and the experiments skill returns a measurable experiment.